**Decision guide: where to start a Claude support request**

Match your situation to an entry point. Fin, mentioned below, is Anthropic's AI support bot, reached through the support messenger.

**The problem is with Claude and you are logged in.** Click your initials or name at the lower left, choose "Help," then "Get help." Click "Send us a message" and "Accept," select the issue, and give details when asked.

**The problem is with the Claude API or Console.** Log in to the Console, click your initials or name at the lower left and choose "Get help"; the messenger appears at the lower right. Continue with "Send us a message," "Accept," and your issue. On both routes, Fin forwards inquiries needing further investigation to the Product Support team for users whose plan and role include human support.

**You are already reading the Help Center while logged in.** The icon in the lower right corner of any page opens the messenger, for any Claude or Console account type.

**You cannot log in.** Click the Help Center's message icon at the lower right, start a conversation and select "I can't login." This covers account deletion, data exports and subscription support.

**You are a Team or Enterprise member who needs access, a seat or an organization-managed feature turned on.** Ask your organization first. Settings > Account usually names the person: an internal help contact if Owners set one, otherwise the Primary Owner.

**You have a regulatory matter.** EU users have a designated single point of contact under the DSA. UK users can report non-compliance with UK OSA duties: illegal content safety duties, content reporting obligations, freedom of expression and privacy, or Anthropic's use of proactive technology in breach of its Terms of Service. Australian users can report non-compliance with the DIS Standard.